A marketing agency is moving a client team to a fresh Slack channel. The developer reviewed the Terraform block, saw instructions and a model, and assumes that is everything Claude has in the old channel.

Terraform doesn't show it all. With Claude Tag (beta, Claude Enterprise organizations only), changing the `slack` argument of `anthropic_beta_claude_tag_slack_channel` replaces the resource and irreversibly removes the old channel from Claude Tag. The new channel doesn't receive the old one's sessions or memory. It also doesn't receive configuration that Terraform doesn't show, such as the channel's list of plugins.

Two tasks belong before the apply. Open the old channel in claude.ai and check it for that extra configuration. Then export any transcripts the agency must keep. Transcripts name the channel by its agent ID, so that is the identifier to look for when picking out the right ones.